**No error came back when I glued the outcome onto the "job 12 is still running" block, yet Claude called `wait` and never reported it. What went wrong?**

Acceptance by the Claude API doesn't make the combined block a good idea. In an async tool call's first running result, text saying that the work is still going can lead Claude to call `wait`, its tool for waiting on results, and not report the outcome.

Replace the block with the final result alone and keep the job ID. Say Claude answered job 12's first running result with an empty response, you left that response out, and the job then finished. The last message becomes:

```json
{
  "role": "user",
  "content": [
    {
      "type": "tool_result",
      "tool_use_id": "toolu_01",
      "content": "Job 12: 227 passed, 1 failed: test_login"
    }
  ]
}
```